**I can't find an `arguments` field on the hillclimb `Turn` type. Where do a tool's inputs go, and how does the report know which tool ran?**

The inputs go in `content`. In the hillclimb state schema (v2), `content` is always a string, and its meaning depends on the turn's `role`. For `tool_call` it holds the pretty-printed arguments, and for `tool_result` it holds the pretty-printed result. The optional `name` field carries the tool's name on those two roles. System, user and assistant turns use `content` for markdown.

```json
{
  "role": "tool_call",
  "name": "search_orders",
  "content": "{\n  \"customer_id\": \"c_42\"\n}"
}
```

Serialize the arguments to a readable string as shown, with `search_orders` replaced by your own tool's name.